**Admin question: we use the Mobile app restriction setting, so I assume that keeps members out of Claude Duet for Mac as well?**

It doesn't. The Mobile app restriction setting doesn't apply to Claude Duet for Mac. The Mac app follows your organization's Claude Duet setting, so that is the one to check. On Team plans, and on Enterprise plans in the private beta, Claude Duet must be on for the organization before members can use the Mac app. A member who meets the other requirements can use it when that setting is on, regardless of the mobile restriction.